**A bracketed label after a blocked command**

While Claude Code cleans up a test environment for Aiko, a QA engineer, one command is stopped, and Claude mentions `[Destructive or Unwanted Actions]`. She wonders whether to explain to Claude why the command failed.

Claude already has that information. Her session is in auto mode, the permission mode where a classifier model reviews actions instead of her. When the classifier blocks an action, Claude receives the reason. In most sessions that reason is the name of the policy or rule the classifier matched, and the bracketed label is one such name. Some sessions may give the reason differently.

If Aiko wants the action to go ahead, she can open `/permissions`, find it under the **Recently blocked** tab, and approve it so that Claude may retry.